The editor of a spy-fiction writing workshop wants a margin note such as "model A passed, model B picked up" whenever a scene changes hands. Her developer currently hardcodes both names from the config file.

The response already names them. When a Claude Fable 5.2 (`claude-fable-5-2`) request uses the Claude API's beta `fallbacks` parameter, which re-runs a policy-declined request on another model, each handover appears as a content block of type `fallback`. In the TypeScript SDK, narrow the block by `type` first. Then `from.model` is the model that declined and `to.model` is the one that continued.

```typescript
for (const block of response.content) {
  if (block.type === "fallback") {
    console.log(`${block.from.model} declined; ${block.to.model} continued`);
  }
}
```

There is one such block per model that ran and declined this turn. Sticky turns have none, so detecting those requires looking for a `fallback_message` entry in `response.usage.iterations`.